Claude Opus 5.6, along with every other Claude 4.7 or later model, refuses extended thinking, the Claude API setting that fixes a thinking budget through `budget_tokens`. A request whose `thinking.type` is `"enabled"` gets a 400 error, so an application that has moved to one of these models cannot bring its old budget back there. The Python SDK arguments differ as follows:

```python
# Returns a 400 error on Claude 4.7 and later models
thinking={"type": "enabled", "budget_tokens": 10000}

# Adaptive thinking, with depth set by effort
thinking={"type": "adaptive"}
output_config={"effort": "high"}
```

Depth on these models is tuned with `output_config.effort` under adaptive thinking.